An attestation's end date can arrive with nothing appearing in the Activity Feed of Anthropic's Compliance API, because only some end dates get an activity. Building an integration that waits for that activity is therefore unsafe. Similar gaps affect the `lapsed` value of `action`, which marks an automatic end of a Security posture attestation. Some changes that could end an attestation are not followed by a `lapsed` activity, and for manual controls it is never recorded at all.